An FAQ bot on the Claude API may spend more time and money reasoning than its routine questions deserve, while an analysis tool may give shallow replies to hard ones. Both problems trace to how readily and how deeply Claude reasons before it answers. The FAQ bot needs that dialed down and the analysis tool needs it dialed up. Disabling thinking is an option on just a few models and is not the best starting point. The setting to change in both cases is effort.